A script that calls the Claude Messages API through cURL or the CLI can still use message threads (beta), where the server holds the conversation briefly and the client uploads only what is new. The SDK thread helper isn't required, and an ordinary SDK request works the same way. Two additions go on every request. One is the `thread` field, set to `{"type": "create"}` on the opening request and to `{"type": "continue", "previous_message_id": "<previous id>"}` afterward. The other is the beta header `message-threads-2026-08-12`, repeated for as long as the thread runs.